`output_config.effort '{level}' is not supported when thinking is disabled on this model. Use effort 'high' or below, or enable thinking.` is the text of a 400 `invalid_request_error` from the Claude API. The `{level}` placeholder holds the effort that was requested, which is `xhigh` or `max`. The message appears when either level is paired with thinking off on Claude Opus 5, Claude Sonnet 5.5, or Claude Haiku 5.5. For Claude Sonnet 5.5, thinking off means the `"between_tools"` type. Its closing advice to enable thinking refers to adaptive thinking.